**Decision guide: fix it in OneLogin or contact Anthropic Support?**

When the email that OneLogin provisions through SCIM differs from the one it sends at SAML SSO login, people cannot reach their Claude seats. Some of the work belongs to the OneLogin admin and some to Anthropic Support.

**First, does the scenario apply?** It covers Enterprise plans and Console organizations that use SCIM provisioning. A Team plan has no SCIM provisioning, so this particular mismatch is not the explanation there.

**Handle it in OneLogin when:**

| What you observe | Where to work |
|---|---|
| Most or all provisioned people share one email format mismatch | The SCIM attribute mapping in the identity provider, since the problem is systemic |
| Only one or two people are affected | Their own profiles, at Users → [Affected User] → User Info |

**Go to Support when:**

- SCIM and SSO attributes look identical and people still cannot access their seats.
- You need to know which email Claude recorded for specific people during SCIM provisioning.
- Ghost accounts or rogue free organizations need cleaning up. Ghost accounts are seats first provisioned under the wrong email; they can outlast the mapping fix, and if they take up all contracted seats, new logins hit an out-of-seats error. After Support deprovisions them, you may have to re-invite or re-provision people under their corrected email.
- An out-of-seats error appears although contracted seats are available.
- "Invite domain not allowed" appears as you re-add people, a sign that your domain may not be verified in Claude.

**What to send:** your organization's domain, the affected person's email, and screenshots of your attribute mappings.